Scan Changes is an option of the Claude Security plugin for Claude Code, which is in beta. It takes the same analysis as Scan Codebase, the plugin's whole-repository vulnerability scan, and points it at a pull request, a single commit, or the changes on a branch. Its research agents don't limit themselves to the diff; they still read the whole repository for context.